For the fifth Monday running, engineering manager Yusuf has typed the same explanation into Claude: put wins first, then blockers, then priorities. He arrived at that order through trial and error, and it keeps his meetings focused.

Explaining a refined approach to Claude multiple times is a good sign that it should become a skill, a saved method that Claude follows automatically. Yusuf can ask Claude to create a weekly team update skill, giving the three-section format, the tone and one past update as an example.

Other refined routines qualify too. A customer feedback analysis skill categorizes responses and surfaces priority requests. A sales call prep skill researches accounts and generates talking points. A research synthesis skill evaluates sources and identifies contradictions. Skills are on Free, Pro, Max, Ultra, Team and Enterprise plans and require Code execution and file creation.